Pre-tax metering means that the Claude Consumption Unit (CCU) quantity Anthropic reports to a marketplace does not include tax. A CCU is the $0.01 USD unit in which marketplace usage of Claude is invoiced. Tax is handled by the marketplace that bills you: AWS Marketplace in the case of Claude Platform on AWS, and Azure Marketplace in the case of Claude in Microsoft Foundry.